**Q:** My Claude API calls from Java are going through a proxy, and I never wrote any proxy code. My client is just `AnthropicOkHttpClient.builder().fromEnv().build()`. Where could that be coming from?

**A:** Check how your JVM is started. Unless you configure otherwise, the Anthropic Java SDK client follows the proxy settings of the JVM it runs in, so a flag such as `-Dhttps.proxyHost` on the `java` command line applies to your Claude requests with no SDK code involved. Look through your launch script or startup options for that kind of setting. If you'd prefer to define the proxy in your own code, the client builder has a `proxy()` method that accepts a `java.net.Proxy` with the hostname and port.